Content retrieved from an outside URL can hold malicious instructions, and what that URL serves today may differ from what it served earlier. Suppose a package of instructions for Claude was reliable when first reviewed but depends on a remote resource; a later change to that resource can compromise it. For this reason, fetching data from external URLs is treated as a particular risk for Agent Skills, even for Skills that are otherwise trustworthy.